**Q: Our old spend script uses the Usage and Cost API. Is that still the one for reporting, and does a Console Admin API key work with it?**

A Console Admin API key can still call it, but the Usage and Cost API is the legacy one. The key works with these reporting APIs for the Claude Console organization it was created in:

| API | Reports on |
| --- | --- |
| Usage and Cost Analytics API | Token usage and cost |
| Usage and Cost API (legacy) | Usage and cost |
| Claude Code Analytics API | Claude Code productivity |

The key has no scopes to select, so one key reaches all three. That same key can also manage the organization through the Admin API, which matters when you decide where a reporting script keeps it.